Claude for Android refunds go through Claude's Support team, and what the user supplies depends on the subscription's state. For an active subscription, the team must check eligibility before helping with a refund, so relevant details should be provided upfront. For an inactive subscription, the user gives Support either the email address associated with their Google Play account or the GPA order number, which is found on the Google Play receipt in the format `GPA.xxxx-xxxx-xxxx-xxxxx`.